Claude Tag has its setup and usage documentation on claude.com, and its product page is at https://claude.com/product/tag. The documentation covers how to set up the integration and how to start using it. Claude Tag itself is a Slack integration, available on Team and Enterprise plans, that runs `@Claude` in a team's channels as the organization's shared identity.